The small startup where Mei works has no database administrator. She is a generalist engineer, and this month she faces two jobs that call for one: a checkout query on their CockroachDB cluster has become slow, and the company wants to serve customers from more than one region.

Included in the CockroachDB plugin for Claude Code is a specialized DBA agent, meaning an agent for database administrator work. The plugin's marketplace listing describes it as having deep knowledge of CockroachDB distributed SQL internals. It is meant for four things: diagnosing performance issues, reviewing schema designs, analyzing query plans and planning multi-region deployments. Mei's slow query falls under the first and third, and her expansion falls under the fourth. She could start the agent with the listing's example prompt "Diagnose why this query is slow".